**Q: A teammate told me `/plan` and `/subtask` are terminal-only, so I've never tried them from claude.ai/code with Remote Control. Is that right?**

Not on newer versions. From Claude Code v2.1.345, both `/plan` and `/subtask` work from mobile and web over Remote Control, which connects claude.ai/code or the Claude app to a session on your own machine. Feature-flag fetching also has to be on.

Pass the task as an argument after the command:

```text
/plan fix the auth bug
```

`/subtask` takes its task the same way. If either command doesn't work from your phone or browser, check both conditions: a version of v2.1.345 or later, and feature-flag fetching left on.